**Specification: a cost ledger for Claude API tasks**

The ledger stores one row per request and reports cost per task. Each response's `usage` object supplies five token counts, and every count is multiplied by its own rate.

| Column | Rate | Claude Opus 5.5 (`claude-opus-5-5`) list price per million tokens |
| --- | --- | --- |
| Uncached input | Input price | $4.00 |
| 5-minute cache writes | 1.25x input | $5.00 |
| 1-hour cache writes | 2x input | $8.00 |
| Cache reads | Differs by model | $0.20 (0.05x input) |
| Output | Output price | $20.00 |

A task's cost is the sum of its rows. The Usage and Cost Analytics API reports the aggregate.

**Rule 1: store cache-read prices per model.** The 0.05x multiplier belongs to Claude Opus 5.5 and must not be copied to other models.

**Rule 2: pick Claude Haiku 5.5 rates per request.** Under long context pricing, the rates depend on that request's prompt length, and the length includes cache reads and cache writes.

**Rule 3: check the speed.** A row whose `usage.speed` is `"fast"` is priced at the fast mode rates.

**Rule 4: use iterations where totals are incomplete.** With compaction or the advisor tool turned on, the top-level totals omit some tokens that appear only in `usage.iterations`, so the ledger sums over that field instead. The advisor tool is a beta feature through which the model running the loop consults another model on demand. Its `advisor_message` entries are charged at the advisor model's rates, which means a single request can need two price lists.